A lab-data notebook has Claude write and run Python to clean instrument readings. Its developer wired the two concerns together: whenever the usage numbers showed a cache miss, the backend treated the sandbox as reset and started the analysis over.

That coupling rests on a wrong assumption. Claude's code execution tool runs code in a container, and the container's state is independent of the prompt cache. A cache hit or miss is not a signal about the container, so the backend should track the two separately.

One caching behavior does involve this tool. Code execution is a server tool, so when a request already carries at least one `cache_control` marker, the Claude API automatically places a breakpoint on its result before the next iteration of the agentic loop. That write always uses the 5-minute TTL and is reported under `cache_creation.ephemeral_5m_input_tokens`.